Who a member is, how they are addressed by email, when their membership began and when it last changed: the Claude API reports these four things for every member of a group. One entry looks like this:

```json
{
  "created_at": "2025-03-12T18:22:41.123456Z",
  "email": "jane.doe@example.com",
  "updated_at": "2025-03-14T09:05:17.456789Z",
  "user_id": "user_01WxYzAbCdEfGhJkMnPqRsTu"
}
```

Objects with these fields, `user_id`, `email`, `created_at` and `updated_at`, fill the `data` array returned by List Compliance Group Members, `GET /v1/compliance/groups/{group_id}/members`.